`design-space-explore` is the Claude for Manufacturing skill that produces a batch of CAD (computer-aided design) variants directly in Autodesk Fusion. It works by applying changed parameters to the model the user already has open. According to the plugin's README, it never designs from scratch and never touches the base model. Its first step is to check whether the thing the user wants to vary actually drives the geometry, and if it doesn't, the skill stops before generating anything.